**What's the gem for Claude called, and how do I set up a fresh Ruby project with it?**

The gem is named `anthropic`, and it is the Anthropic Ruby SDK for the Claude API. Make a directory, initialize it with `bundle init`, and add the gem:

```bash
mkdir claude-quickstart && cd claude-quickstart
bundle init
bundle add anthropic
```

The name you require matches the gem name:

```ruby
require "anthropic"

client = Anthropic::Client.new
```

Save your code as `quickstart.rb` and start it with `bundle exec ruby quickstart.rb`. Before the first request you need credentials: export `ANTHROPIC_API_KEY`, which the SDK reads automatically, or sign in using `ant auth login` from the `ant` CLI, the recommended option for local development.